A hobbyist already has a working local server that indexes his music folder and talks over standard input and output (stdio). He worries that turning it into a one-file install will mean rewriting his tools.

No rewrite is needed. In an MCPB bundle, which packages a local MCP server with its runtime, the host reads `manifest.json`, launches `server.mcp_config.command` as a stdio MCP server and pipes messages to it. For a Node server, that part of the manifest looks like this:

```json
"mcp_config": {
  "command": "node",
  "args": ["${__dirname}/server/index.js"]
}
```

According to the `build-mcpb` skill in Anthropic's mcp-server-dev plugin, the code is a standard stdio MCP server with nothing MCPB-specific in its tool logic. From the code's perspective it is identical to a local stdio server, and the only difference is packaging.